**Q: We get web form leads late at night. Since the Small Business plugin has a skill called speed-to-lead, does it fire off the reply automatically once the inbox skill passes the lead along?**

It doesn't send anything by itself. In Anthropic's Small Business plugin, the inbox-manager skill hands web form notifications, inbound inquiries, and "do you handle…" questions from strangers to `speed-to-lead`. That skill qualifies the lead, writes the instant reply with real meeting times, and flags hot leads for a human. The reply remains a draft, though: `speed-to-lead` never sends on its own, and the message waits for the owner's yes like every other draft from the inbox. As inbox-manager's instructions put it, "The handoff moves the qualifying work, not the send permission."